**Q: So in the initiating-coverage model, past years sit on the same tabs as the forecast, with the assumptions right there in blue. Have I got that right?**

Yes. In Task 2 of the initiating-coverage skill (Anthropic's anthropics/financial-services repository), 3-5 years of actuals are entered directly into the Income Statement, Cash Flow Statement and Balance Sheet tabs, with historical years in columns and projected years following. A note in Step 1 says assumptions are documented in each tab as blue text inputs, not in a separate tab, although the revenue requirements in Step 2 still say "Link all projections to Assumptions tab". The projection assumptions are informed by historical trends: revenue CAGR (compound annual growth rate), margin progression, OpEx leverage, working capital patterns and CapEx as % of revenue.